**Checking, changing or removing an end customer's profile (Claude API beta)**

When an end customer closes their account, the organization can remove the user profile that it registered for them in the Claude API beta:

```
DELETE /v1/user_profiles/{user_profile_id}
```

Changing only some details takes a POST to the same path, which leaves unsent fields as they are. Checking what is stored takes a GET by the profile's ID. These three operations are called Delete User Profile, Update User Profile and Get User Profile.